A car rental manager named Tomasz needs to know that the person signing up online is a real individual who matches the document they present. A name typed into a form does not settle that. The Didit plugin in the Claude marketplace covers this kind of check. According to its listing, the Didit MCP server, which connects Claude to Didit's identity and fraud tools, verifies individual identities in three ways: ID checks, biometric liveness and face matching. The ID check concerns the document, liveness concerns whether a live person is present, and face matching compares faces. The listing says these capabilities are reached over natural language, so Tomasz would phrase his request to Claude in plain words.